The Files API is unavailable on Claude Models on Google Cloud (Google managed), the Claude offering that Google operates within Google Cloud's Agent Platform. URL sources for images and documents are unsupported there as well. Among server-side tools, three are missing from the offering: code execution, web fetch, and advisor. The web search tool is a separate tool from web fetch, and the Google managed offering does support it.